A developer who maintains AI agents for customers in several languages spends hours rewording prompts, trying to get more out of the same amount of text. ChatAndBuild, a no-code app development platform built on the Claude Platform, was working on a tool for that problem. At the time of Anthropic's customer case study, the company was developing a Language-Optimized AI Development Suite. It was intended to help developers automatically optimize their prompts and agent training across languages to maximize capability per token, a token being a unit of text that a model processes. ChatAndBuild had reported that dense languages like Japanese could need 40-60% fewer tokens than English for complex application requirements. The suite was described as in development, not as released.